# Comparison: querying, alerting and styling in the Better Stack plugin

According to its Claude marketplace listing, Better Stack offers observability, error tracking, cloud hosting, real user monitoring, incident management, AI SRE and an MCP server. The Better Stack plugin for Claude comes with skills, each a guide or reference on one topic. Three of them handle different sides of monitoring data.

| Skill | Kind of material | Subject |
|---|---|---|
| collector-queries | Metrics queries, called "proven" by the listing | Better Stack Collector sources |
| chart-alerts | Guide | Creating and managing chart alerts |
| chart-styling | Reference | Chart styling and advanced settings |

**Data.** The scope of collector-queries is set by the type of data source: it applies where the source tool shows the Platform "Collector". Among its queries are `node_*` metrics for each host and `container_resources_*` for each container and each service.

**Alerts.** A request decides when chart-alerts is loaded. Its description lists being asked to create alerts on charts, to set up alerting or to configure monitoring thresholds.

**Presentation.** How a chart looks is the concern of chart-styling. Its topics include heatmap color categories, gauge bounds, custom units, tuning of the y-axis, and the colors and order of series.

The word "thresholds" appears in two of these descriptions, attached to different things. Monitoring thresholds are a trigger for chart-alerts, whereas chart-styling covers the coloring thresholds of number charts. A user asking about the first wants alerting configured, and a user asking about the second wants to control the coloring of a number chart.